**Q: The Resources list in the clinical-trial-protocol skill's template is handy. It stays in the final protocol as a reference for site staff, doesn't it?**

It doesn't. FDA-Clinical-Protocol-Template.md, in the anthropics/healthcare repository, instructs writers to remove Resources, its list of links to regulations and guidance documents, before finalizing and distributing the clinical trial protocol. The Preface, which explains the template's purpose, carries the same instruction and is also removed before the protocol is finalized and distributed.

As for navigating the finished document, the template notes that its section headers include formatting to generate a table of contents.